**Where did `.gcp-credentials.json` go?**

*I remember finding a `.gcp-credentials.json` in every session folder after signing in with Google. We updated Claude Desktop, and now they're all gone. Did something break?*

Nothing broke, because that file belongs to older versions. Before version 5.1231.0, Claude Desktop on 3P with Google Cloud's Agent Platform (formerly Vertex AI) wrote the user's Google refresh token from in-app Google sign-in to a `.gcp-credentials.json` file in each session's folder. Starting with 5.1231.0, the app deletes those files at launch. The refresh token now stays in the app, encrypted with Keychain on macOS or DPAPI on Windows, and each session receives a short-lived access token. Don't build anything on that file, since the app no longer writes a credentials file for this sign-in.